**Q: Will SEP-2207 break my existing MCP deployment? I run an MCP server plus a client that has been asking for `offline_access` for a while.**

It won't. SEP-2207, the Model Context Protocol (MCP) refresh token guidance created on 2026-02-04 and now Final, is fully backward-compatible. Clients that already request the `offline_access` scope, which asks for a refresh token, continue to work. So do Authorization Servers that already check client capabilities. MCP servers are not required to make any changes, although the proposal says they SHOULD NOT advertise `offline_access` in `WWW-Authenticate` headers or Protected Resource Metadata. The guidance is additive and leaves existing required behavior as it was. This describes the design as accepted; the current MCP specification and its changelog cover anything changed afterward.